The Models API works as a live feature lookup for Claude models. Each model it returns carries a `capabilities` object, and listing the models and reading that object shows which ones support structured outputs, effort, thinking or another feature. A cached table of models should not be trusted for this question. In the Anthropic Python SDK, with `client` as the SDK client, this finds the models with structured outputs:

```python
ids = [m.id for m in client.models.list()
       if m.capabilities and m.capabilities.structured_outputs.supported]
```

The `m.capabilities and` test is there because `capabilities` can be `None`.